Priya is building a code-review bot and wants to check that a follow-up question can pick up an earlier conversation through external storage. Her team hasn't provisioned a database yet, and she was about to write a throwaway dictionary wrapper as a stand-in.

The Claude Agent SDK already includes one. A session store is an object that the SDK mirrors session transcripts to and reads them back from on resume, and the SDK ships `InMemorySessionStore` for development and testing. In TypeScript it comes from `@anthropic-ai/claude-agent-sdk`:

```typescript
import { InMemorySessionStore } from "@anthropic-ai/claude-agent-sdk";

const store = new InMemorySessionStore();
```

In Python it comes from `claude_agent_sdk`:

```python
from claude_agent_sdk import InMemorySessionStore

store = InMemorySessionStore()
```

Priya can pass the same instance to two `query()` calls, adding `resume` on the second, and confirm that the agent remembers the first. For her deployed bot, she would implement a `SessionStore` adapter against her own backend.